**Should I run setup on each extra Docker Compose host so they all pick up the new CA for our Claude Enterprise MCP tunnel?**

Don't. Setup belongs on the first host only. On an added host, it can add a second certificate authority (CA) to the tunnel and replace that host's certificate. An added host uses its first host's CA, so when the install switches to a CA that setup added, you copy the new server certificate from the first host to each added host. Do the copy while serving the new certificate, after the OpenSSL 3 check prints `OK` on the first host. Every added host must have it before you test the tunnel with a tool call. Research preview tunnels need release 3.0.0 or later for this.